Parallel reading followed by a single consolidation step is one shape a multi-agent program can take in Claude Managed Agents (beta). Three agents go through contracts simultaneously, and the program hands what they return to one more agent that works with those results. The simultaneous part is called fanning out, and the stages are phases, here named "Read the contracts" and "Reconcile the findings." No fixed template applies: the agent gives every workflow it writes its own phases and agents.